**Reading efficiency claims: a worked example from Smartsheet's use of Claude**

A reported gain is easier to interpret once its unit, its scope and its status as measured or projected are clear. The Smartsheet case study on claude.com, about the work management company's early 2026 deployment of Claude, offers several figures to sort this way.

*Time per task.* Code documentation that previously took two weeks took four hours with Claude Code. This is a before-and-after comparison for a single kind of work.

*Build time versus savings.* Smartsheet's team built an AWS cost management analysis tool in 30 minutes. The build time is a reported result, but the savings of hundreds of thousands of dollars annually were a projection.

*Share of workload.* Claude-powered agents handled 30% of IT helpdesk tickets automatically, shortening the queue for the support team.

*Cost and latency.* Prompt caching, the reuse of prompt content already processed, cut operational costs by 60% across Smartsheet's API integration and improved response latency by 20%. The two cache hit rates differ in scope: 70% is the overall rate, and 90% applies to follow-up queries.

Some results come with no efficiency figure and should be read as descriptions. A technical account manager built a pipeline for predictive churn scoring that links Snowflake health data to Smartsheet, and sales teams scaled personalized outreach. The engineering team's 9-agent SDLC (software development life cycle) template is likewise described by its coverage: architecture planning, implementation, code review, merge request processing and accessibility remediation. Drew Garner, Smartsheet's SVP of AI & Data Platform, placed Claude Code at the center of "a mental model shift from writing code to directing an AI team."